The BambooHR listing in the Claude marketplace describes two routes by which Claude gets HR numbers once the connection is made. Claude can run reports that are already saved in BambooHR, or it can build ad hoc queries, meaning one-off queries put together for a particular question, against the company's employee data.